**Our registry cleanup job deletes superseded images**

*Question:* Hey folks, we have a nightly job that removes an image as soon as a newer tag is pushed. We're about to upgrade self-hosted Claude Managed Agents on Kubernetes to 0.20.0. Anything it could break?

*Answer:* Yes, exempt the old sandbox image from that job before you push the new release's images. Some sessions that already exist go on using the old sandbox image after the upgrade, so it has to remain in your registry alongside the one built from the new archive.

It's wise to exempt the other old images as well. The old images, archive and settings are what you keep for a rollback.